# Troubleshooting: server logs disagree with Claude directory metrics

**Symptom.** Your published remote MCP server's logs show more activity than its metrics in the Claude directory developer portal, or some figures are missing altogether.

**Cause 1: the traffic did not come from Claude.** The metrics measure only Claude surfaces such as claude.ai, Claude Desktop and Claude Code. Anthropic cannot see connections made from other MCP clients, or local servers running on a user's own machine, so neither is counted. Extra activity in your logs is expected.

**Cause 2: the data has not caught up.** The metrics are in beta. They are calculated once a day from directory usage and may trail by as much as 24 hours.

**Cause 3: volume is under a display threshold.** A time window with fewer than 5 calls is omitted, as is a per-tool row with fewer than 5 calls. Per-product rows need at least 50 calls to appear.

**Cause 4: you are counting different messages.** **Tool calls (30d)** totals the `tools/call` requests Anthropic received in the last 30 days. Log lines for `initialize` or `tools/list` have no counterpart in it. Retries and requests turned away for authentication problems do count, because the figure tallies requests rather than users.

**Cause 5: the transport.** Tool call totals, error rates and latency are recorded at Anthropic's HTTP connector proxy. When users reach the server only over the legacy WebSocket transport, those three are absent. The **Used a tool** count and directory rank still appear, since they come from the MCP message stream, which spans both HTTP and legacy WebSocket.